**First day with Claude. I've run `pip install anthropic`. What does the simplest possible question-and-answer call look like?**

Create a client and call `client.messages.create` with three arguments: `model` names the Claude model, `max_tokens` sets the token limit, and `messages` is the list of conversation turns, each with a `role` and `content`. With the Anthropic Python SDK:

```python
import anthropic

client = anthropic.Anthropic()

response = client.messages.create(
    model="claude-opus-5-6",
    max_tokens=16000,
    messages=[
        {"role": "user", "content": "What is the capital of France?"}
    ]
)
```

`anthropic.Anthropic()` finds credentials in your environment, for example `ANTHROPIC_API_KEY`. The answer comes back in `response.content`, which is a list of content blocks.